Every morning Oksana, a data engineer, starts Claude Code from a shell that exports `ANTHROPIC_MODEL` with her favorite model. Today the session opened on a different one, and when she ran `/model` her usual choice wasn't in the list at all.

Her employer is on a Claude Enterprise plan, and an admin has disabled that model through organization model restrictions (Claude Code v2.1.187 or later). A restricted model disappears from the `/model` picker. If it is named at startup instead, whether by the `--model` flag, the `ANTHROPIC_MODEL` environment variable, or the `model` setting, Claude Code prints this notice:

```
Model "<name>" is restricted by your organization's settings. Using <model> instead.
```

The session still starts, on an allowed model. Oksana can read the notice to see which model she was given, then open `/model` to pick from the ones that remain and update her environment variable to match.